**Building a model dropdown for a PDF Q&A tool on Claude Platform. Which model IDs should I gray out?**

None of the active ones, since every active Claude model supports PDF processing. The model IDs listed for PDF support are:

- `claude-fable-5-2`, `claude-fable-5-1`, `claude-fable-5`
- `claude-mythos-5-2`, `claude-mythos-5-1`, `claude-mythos-5`, `claude-mythos-preview`
- `claude-opus-5-6`, `claude-opus-5-5`, `claude-opus-5`, `claude-opus-4-8`, `claude-opus-4-7`, `claude-opus-4-6`, `claude-opus-4-5-20251101`
- `claude-sonnet-5-6`, `claude-sonnet-5-5`, `claude-sonnet-5`, `claude-sonnet-4-6`
- `claude-haiku-5-5`, `claude-haiku-4-5-20251001`

Your tool should still enforce the page cap per request: 600 pages, or 100 when the request's context window is under 1M tokens.